`workspace_ids` and `applies_to_all_workspaces` are two ways a Claude API federation rule (the beta `BetaFederationRule` object) can be enabled for workspaces, and both bring a membership requirement. The rule's target service account must be a member of the workspace that the minted token is scoped to. The account is implicitly a member of the default workspace. Rules that carry only the legacy `workspace_id` binding do not enforce this requirement.